**Q: Can I use `match/case` on Claude batch result types in a shared Python library? Some of my users run 3.8 and others run 3.12.**

Only the users on Python 3.10 or later could run it, because `match/case` syntax requires Python 3.10+. For earlier versions, branch on `result.result.type` from the Message Batches API with an `if/elif` chain, which also runs on 3.12:

```python
for result in client.messages.batches.results(message_batch.id):
    kind = result.result.type
    if kind == "succeeded":
        print(f"[{result.custom_id}] Succeeded")
    elif kind == "errored":
        print(f"[{result.custom_id}] Errored")
    elif kind == "canceled":
        print(f"[{result.custom_id}] Canceled")
    elif kind == "expired":
        print(f"[{result.custom_id}] Expired - resubmit")
```

This Anthropic Python SDK loop handles all four result types. `client` is an `anthropic.Anthropic()` instance and `message_batch` is the batch whose results you're reading.